**Design note: who holds the state in a tool-enabled Claude conversation**

An application that adds tool use to the Claude Messages API owns the conversation state. Claude keeps no history between API calls, and this holds for conversations with tools as much as for plain chat, so the developer manages the history by hand.

In Python that state is a `messages` list. The Claude Academy course on Claude with Google Cloud's Vertex AI opens a conversation this way, where `client` is the API client, `model` names the Claude model and `get_current_datetime_schema` is a JSON schema describing a function:

```python
messages = []
messages.append({
    "role": "user",
    "content": "What is the exact time, formatted as HH:MM:SS?"
})

response = client.messages.create(
    model=model,
    max_tokens=1000,
    messages=messages,
    tools=[get_current_datetime_schema],
)
```

This call is the first of five stages. In the second, the application receives an assistant message made of multiple blocks, with text and tool use together. The third stage is local work: extracting the call details and executing the function. The fourth returns the tool result to Claude along with the complete message history, and the fifth is the arrival of Claude's final response.

The call details for stage three sit in the ToolUse block of the assistant message. That block has the type `"tool_use"`, a function name such as `get_current_datetime`, input parameters that follow the developer's JSON schema, and an ID for tracking the tool call.

Stage four is where ownership of state matters most. The request must carry the full history, so the design has to keep every earlier message, with all of its blocks, available for sending again.